# Design note: which Claude Code version a self-hosted runner should have

Self-hosted environments, in public beta on Team and Enterprise plans, execute Claude Code cloud sessions through runner processes on infrastructure that the organization operates. Because the runner ships inside the standard `claude` binary, choosing a runner version means choosing a Claude Code version. Three thresholds matter.

| Version | What it provides |
|---|---|
| v2.1.224 | The `self-hosted-runner` subcommand, including the guided setup |
| v2.1.229 | The minimum for a runner that serves Claude Tag sessions |
| v2.1.341 | The guided setup's offer to restart a stopped runner |

**v2.1.224.** Any standard install method is acceptable, but earlier versions don't know the subcommand. The failure is easy to misread. Normally this command opens an interactive session that guides you through creating the environment in the admin UI, starts a local runner, confirms its registration and writes `./runner-setup/CHEAT-SHEET.md`:

```bash
claude self-hosted-runner setup
```

An older binary treats those words as a prompt and starts a Claude session with them.

**v2.1.229.** Claude Tag sessions add a second dependency besides the version: `python3` has to be on the runner's `PATH`, because the hooks that the control plane supplies for those sessions run `python3`.

**v2.1.341.** The guided setup's last step can stop the runner it launched, whereas leaving earlier keeps it running. From this version on, a setup that ends with the runner stopped offers to start it again. Below it, the cheat sheet has the instructions for starting the runner.

Git has its own floor of 2.24, and certain git options used in production deployments call for newer releases.